**Why a GitHub organization member cannot publish under the org's name**

Stopping ordinary members from publishing servers, or overwriting existing ones, under an organization's name is the reason the official MCP (Model Context Protocol) Registry looks at a user's GitHub role. Every user who authenticates with GitHub receives a personal namespace, `io.github.<your-username>/*`. Belonging to an organization adds nothing beyond that, since plain membership no longer qualifies. Only the Owner role unlocks the organization namespace, `io.github.<orgname>/*`. The registry is in preview and may see breaking changes.